**Does Claude Opus 5.5 think at all on `low` effort? And how much more at the upper levels?**

In Anthropic's example it thought a little at `low` and far more at the top. Effort is the setting for how many tokens Claude spends on a response. One prompt, asking for a recommendation in under 200 words, was sent at every level, and three runs on Claude Opus 5.5 produced these thinking token ranges: 14–16 at `low`, 77–97 at `medium`, 19–116 at `high`, 234–275 at `xhigh`, and 2,958–6,427 at `max`.

The `high` range reaches both below and above the `medium` range, since runs vary. These figures belong to that prompt and that model, and a different prompt or model will give different counts.